`waypoints/protocol_complete.md` is the final concatenated protocol in the clinical-trial-protocol skill from Anthropic's healthcare plugin (anthropics/healthcare). Step 4 does not write it. According to the closing notes of Step 4, that step generates the last protocol sections, but they are "not yet concatenated" when it ends. The user has to proceed to Step 5, which joins the pieces and creates this file.